**We're opening a fresh Vertex project for Claude Fable 5.1. Our old project tolerates edited chat history. Will the new one?**

Check the date of first use. On Vertex and Bedrock, Claude Fable 5.1's 400 for edited conversation history applies to accounts and projects that first used Claude there on or after August 31, 2026. A project starting from that date should expect the error. Older accounts and projects might or might not receive it, so your existing project's tolerance isn't guaranteed either.

The underlying behavior is called preserved thinking: editing earlier turns invalidates the model's thinking blocks. Opt-in controls for it exist as a beta on the Claude API, Claude Platform on AWS, Bedrock and Vertex. Availability of that beta on Foundry is unconfirmed.